`relay` is the name that the tunnel client's log gives to Anthropic's tunnel endpoints in a Claude Enterprise MCP tunnel. The line `relay disconnected, reconnecting` is expected, since Anthropic can close a connection at any time, such as during its own deployments. The client reconnects without help, and new requests travel over another open connection. Troubleshoot the tunnel client's connection if the `attempt` value keeps rising, if all connections stay down for more than 1 minute, or if a pod stops being Ready.